A token minted by Workload Identity Federation on Claude Platform is scoped to a workspace, and the request has to say which one if the federation rule spans several workspaces or all of them. `ant` CLI users do so by adding `workspace_id` to a federation profile and naming that profile in `ANTHROPIC_PROFILE`. Raw callers include a `wrkspc_...` ID as `workspace_id` in the body, and SDK users export `ANTHROPIC_WORKSPACE_ID`. An exchange that skips this gets a `401`, logged in the authentication history as `workspace_id_required`.